A craft brewery's purchasing agent should read only a hop supplier's catalog folder, stop after a few pages, and show where each price came from. The developer building it on Managed Agents sketches all three limits before checking which ones exist.

Page reading comes from web fetch, which is on by default in the Managed Agents agent toolset. It takes fewer settings there than in the Messages API:

- Domain lists can be set on the toolset's `web_fetch` entry, but they cannot contain paths. The supplier's domain can be listed; its catalog folder cannot.
- `max_content_tokens`, which limits how much fetched content comes in, goes on the same entry.
- `max_uses`, `citations` and `cache_control` are not available.

So the fetch cap and citations are not options in Managed Agents. If they are essential, the Messages API accepts `max_uses` and `citations` on a `web_fetch` tool in the request's `tools`.